**Token overhead of `text_editor_20250728`**

*Input token overhead for the Claude text editor tool? Same on all models?*

No, there are two figures for `text_editor_20250728`, the July 2025 version of the Anthropic-defined tool that lets Claude view and edit files:

| Models | Additional input tokens |
| --- | --- |
| Claude 4.7 and later, and Claude Mythos Preview | 974 |
| Claude 4.6 and earlier | 745 |

These tokens come in addition to the base tokens of your Messages API request. Moving from Claude Opus 4.6 (`claude-opus-4-6`) to Claude Opus 4.7 (`claude-opus-4-7`) therefore raises the tool's overhead from 745 to 974 input tokens, a difference of 229. Look up the figure again whenever you change models.